While debugging a Go logbook tool for amateur radio operators, a hobbyist prints every incoming event whole and gets clutter. What she wants is Claude's sentences, the input it is composing for her callsign lookup, and a line break when a reply ends.

Events from the Claude Go SDK's streaming tool runner (beta, created with `NewToolRunnerStreaming`) are sorted by type switches. The first switch is on `event.AsAny().(type)`. An `anthropic.BetaRawContentBlockDeltaEvent` carries an incremental piece of content and needs a second switch on `Delta.AsAny().(type)`: `anthropic.BetaTextDelta` exposes `.Text`, and `anthropic.BetaInputJSONDelta` exposes `.PartialJSON`. An `anthropic.BetaRawMessageStopEvent` marks the end of a message.

```go
for events, err := range runner.AllStreaming(ctx) {
	if err != nil {
		log.Fatal(err)
	}
	for event, err := range events {
		if err != nil {
			log.Fatal(err)
		}
		switch eventVariant := event.AsAny().(type) {
		case anthropic.BetaRawContentBlockDeltaEvent:
			switch deltaVariant := eventVariant.Delta.AsAny().(type) {
			case anthropic.BetaTextDelta:
				fmt.Print(deltaVariant.Text)
			case anthropic.BetaInputJSONDelta:
				fmt.Print(deltaVariant.PartialJSON)
			}
		case anthropic.BetaRawMessageStopEvent:
			fmt.Println()
		}
	}
}
```